**Is it true that avoiding a multi-vendor setup was part of why Humach liked Claude?**

Yes. Kelly Uhlrich, COO at Humach, emphasized the importance of a unified solution for customer experience management that does not rely on multiple vendors. The Claude customer case study on Humach accordingly calls Claude's ability to handle multiple use cases within a single model family a significant advantage. The study lists this under versatility, one of the reasons Humach and its partner Innovative Solutions chose Claude in Amazon Bedrock.